**So the TurboTax plugin for Claude is just a calculator, no way to reach a person?**

It goes beyond estimating. The Claude marketplace listing for Intuit TurboTax says, "When you're ready for expert help, connect with trusted tax pros," and the plugin's tagline mentions connecting with "live tax experts." The listing lays out a sequence: a user starts with the tax estimator, which shows a refund or amount owed along the way, and connects with a tax professional once they are ready for that help. "Trusted" is the listing's own description of those pros. One of the three tools listed for the plugin is named expert_search.